A data protection officer reviews a support vendor's agreement under which data about EU and UK customers will go to a country that has no adequacy decision. The transfer clauses are signed, and he wonders what else must be in the file.

The checklist for Data Processing Agreements (DPAs) in Anthropic's compliance-check skill, from its legal plugin, names three further items. A transfer impact assessment should be completed when transferring to countries without adequacy decisions. Supplementary measures, which may be technical, organizational or contractual, should address any gaps that the assessment identifies. And if UK personal data is in scope, the UK International Data Transfer Addendum should be included.

All three conditions are relevant to his case, with the measures depending on what the assessment finds. The skill does not provide legal advice, and qualified legal professionals should review its assessments.